Developers who want to build MCP Apps with interactive user interfaces while working in Claude Code can find a skill for that purpose on the Claude marketplace. The plugin that offers it is marked as Anthropic verified, and it is named simply MCP Apps, after the apps it is meant to help build.